Someone who wants to investigate findings, run queries on assets, or take action on tickets in an eSentire Atlas environment from within Claude can use a plugin built for that purpose. The Claude marketplace offers it under the name atlasFindings, describing it as a way to search, investigate and act on Atlas data. Its page is claude.com/marketplace/plugins/atlasfindings.